At a podcast network, a developer can take plugins away from Claude's Slack setup without trouble, but each attempt to add one fails with `400` and `cmek_not_ruled_out`. Nobody there has switched on an encryption key of their own.

This error comes from the Claude Tag API (beta, Claude Enterprise only) on a request that adds to a Bundle, the object whose contents include plugins, repositories, credentials, and domain entries. CMEK means customer-managed encryption key. Being approved for CMEK is enough to trigger the error, and so is a setup in which Anthropic cannot rule out such a key. Remove-only requests stay allowed in those cases, matching the symptom.

An organization that does use CMEK can see the same code, as one of three responses to an add; the others are `400` `cmek_operation_unsupported` and `403` `compliance_configuration_restricted`. The Anthropic account team can say what the organization can change.